**Giving the second model a clean start**

After a refusal, a developer may prefer that another model redo the whole turn. Under Resumable Messages (beta on the Claude API), leaving all of the turn's complete blocks out of `messages` produces that result, and a refusal that arrived before any block completed leads to it too. The other model begins again, and server tools can execute a second time. Throw away the omitted blocks, and give `container` the same treatment it had in the first request of the turn.